A retailer renewed the expired server certificate on its Claude Enterprise MCP tunnel, which links Claude to store sales reports. The renewal succeeded, yet some pods in the Helm install still sit in `Init`, and nobody knows why the automatic renewal stopped.

For certificates that the setup component issues, two steps remain. First, the new certificate has to be put in use. On Helm, the engineer deletes each pod that is still in `Init`, so it restarts. On Docker Compose, the equivalent is copying the new certificate to any added hosts.

Second, whatever stopped the daily renewal needs correcting. On Helm, that means reading the logs of the renewal CronJob's failed Jobs and checking the `cert-renew` rule in the egress policy. A Docker Compose install checks its renewal schedule instead.